Connecting an Anthropic SDK application to Claude Models on Google Cloud (Google managed) takes an identifier that depends on the language. Rust code uses `vertex::Client`, Ruby uses `Anthropic::VertexClient`, and PHP uses `Anthropic\Vertex\Client`. A Java program works through `VertexBackend`, a Go program through `vertex.WithGoogleAuth()`, and a C# program through `AnthropicVertexClient`. In TypeScript and Python, the name is `AnthropicVertex`.